The setup form of a login service asks which signing algorithm to expect, and the developer of a coworking desk-booking app has no idea what to pick for Claude account logins. Nobody on his team has touched any signing option since the app was created.

In that case the answer is ES256. Sign in with Claude, currently in beta, signs an app's ID tokens with ES256 until someone switches the app to RS256 in the Claude Console. Those two algorithms are the only ones that Anthropic uses for these tokens, so other entries in the form's list don't apply.

He can confirm the choice in two places. The **ID token signing algorithm** on the app's **Settings** tab in the Claude Console shows the current value, and the `alg` field in a token's header names the algorithm that signed it.